**Office hours: two engineers read a credited retry**

*Mina:* Our request to Claude Opus 5.5 read 100,000 tokens from cache and was refused. It had the `fallback-credit-2026-07-01` beta header, so we got a fallback credit token and retried on Claude Opus 4.8. I expected a large cache write in the response, and it isn't there.

*Tomas:* That is how this Claude Platform beta shows itself. It shifts tokens between two `usage` fields. Whatever comes off `cache_creation_input_tokens` is added to `cache_read_input_tokens`, one for one.

*Mina:* So nothing was cached on Claude Opus 4.8, and our next turn starts cold?

*Tomas:* No. The cache was written anyway, and your next turn on that model can read it. The credit touches what you pay and nothing else.

*Mina:* What did it save?

*Tomas:* Suppose Claude Opus 4.8 counts the prompt the same way. Without the token, those 100,000 tokens are 5-minute cache writes at $6.25 per million, or $0.625 in USD. With it, they are cache reads at $0.50 per million, or $0.05. Read prices vary by model, so don't carry those rates over to a different fallback model.

*Mina:* Why did you say "suppose"?

*Tomas:* Because the amount is measured by the fallback model's count of the prompt. There is also a ceiling: it can't exceed what the refused request read from its cache. And the cache is valued at the 5-minute write price, which is why the comparison uses $6.25.